An engineer named Tobias keeps losing time and detail between planning a feature and designing it, and lengthy assessments still let issues surface later. Anthropic's article "The path to an AI-native SDLC" lists these as common problems of the Design stage of the software development lifecycle.

Its first level, Crawl, has an engineer produce a design doc with Claude, while security, compliance and privacy impact assessments stay separate. The next level, Walk, brings those policies into the writing itself. Once intent.md, the file stating what to build, is accepted, Claude uses it as a trigger to write one spec.md that covers both requirements and design. As it writes, Claude applies policies maintained by the security, compliance and privacy teams. For Tobias, moving to Walk means a single spec drafted under those policies instead of a design doc with assessments running apart from it.